Thinking output that always comes back as a summary, with no extended thinking budget to set, is the expected behavior on two models: Claude Fable 5 and Claude Mythos 5. Both run on adaptive thinking and support no other thinking type. An integration that depends on extended thinking budgets, or on thinking output in anything other than summarized form, relies on something these two models do not provide.